# Choosing a migration path for a Claude Enterprise MCP tunnel

An MCP tunnel in Claude Enterprise needs migrating when it doesn't run a supported release, or when it needs a later one. No single procedure fits every tunnel. The correct steps follow from what the tunnel runs today, and the wrong ones can cut it off. To find the starting point, open the tunnel's page in claude.ai under **Organization settings > Tunnels** and match what it shows to one of these cases.

**A Connect tokens section, with no Beta badge and no Beta token.** The tunnel is on release 3.0.0 or later. Follow the normal upgrade to a new release.

**No Connect tokens section and no banner.** This is a research preview tunnel, and the organization lacks access to MCP tunnels. Ask the Anthropic account team for access, then look at the page again.

**The banner "This is a beta tunnel".** The install uses Helm chart 2 or earlier, or the Docker Compose file from the research preview. It can't be upgraded in place, so replace the tunnel.

**The text "Use connect tokens for this tunnel", or a Beta token.** Two starting points look the same here. A `3.0.0-alpha` release of the chart follows the alpha upgrade procedure. Release 3.0.0 or later that was upgraded from alpha follows the normal upgrade.

The **Beta** badge doesn't settle the choice among the beta-banner case and the two alpha-related cases. For those, decide by the banner or the token, and read the checks for upgrading from research preview before changing anything.